Creating a poll or an interpreter entry for a Zoom Events session uses an `update` OAuth scope, because one endpoint handles both creating and updating. For polls that scope is `zoom_events:update:session_poll`, and for interpreters it is `zoom_events:update:session_interpreter`. The matching list endpoints use plural resource names: `zoom_events:read:list_session_polls` and `zoom_events:read:list_session_interpreters`. Adding `:admin` gives the second listed scope in every case. The Zoom plugin for Claude, a partner-built entry in anthropics/knowledge-work-plugins, documents these endpoints in the Sessions table of its Granular OAuth Scopes reference.